**We put a CLAUDE.md in every package, and honestly it's become a mess: contradictory rules, outdated files, nobody looking after the top-level one. Should each dev just clean up their own?**

Individual cleanup is usually not where this gets solved. As a codebase grows, per-directory CLAUDE.md files (the instruction files Claude Code loads) get hard to govern: conventions drift apart, files go stale, and the root has no owner. The job typically belongs to the team that maintains the repository's Claude Code setup, not to each developer in their own area.

The remedy is to take conventions and reference material out of always-loaded CLAUDE.md and move them to mechanisms that load on demand. There are three: skills, plugins, and MCP servers.